A user of Anthropic's commercial-legal plugin (claude-for-legal repository) who actually serves several clients but finds matter workspaces disabled is pointed to this command, choosing a private-practice setting:

```
/commercial-legal:cold-start-interview --redo
```

The suggestion is triggered when `Enabled` is `✗` under `## Matter workspaces` in `~/.claude/plugins/config/claude-for-legal/commercial-legal/CLAUDE.md`, the file Claude is instructed to read first. For a single-client in-house practice that setting is normal, so Claude is to explain it rather than error, and nothing further runs. These are the opening instructions of the `matter-workspace` skill.